**Suppose I need a deck built in Rogo's Felix. What do I hand over, and what happens next?**

Felix is Rogo's agent orchestrator for financial workflows, and Head of Product Strib Walker walked Anthropic through a typical run. You start with some guidance and raw inputs: financials, documents, a banker brief, or other data room materials. Research is then conducted within the platform, and financial data is pulled and substantiated directly from your inputs. Supporting materials and backups get built alongside the core narrative. After that, Rogo shells out the deck and starts populating it.

Walker said the output is almost always a deck or a financial model, so Rogo needed structured PowerPoint and Excel output "at institutional quality, not a generic approximation of it."